Plugin marketplace sync in Claude Desktop on 3P depends on the pin, which fixes the version that devices get (`ref` as a full commit SHA, or `manifestSha256`). A pinned marketplace syncs when the device receives the new pin. An unpinned one syncs at launch, about every 10 minutes, and when a user opens a new session, **Plugins**, or **Settings**. If an unpinned marketplace uses `userGit` or `credentialHelper`, checks triggered by opening or returning to a new session, or by opening Plugins or Settings, run at most once every five minutes. A new skill can then be missing from the `/` list until the user sends the first message.